**Q: Is a cached system prompt permanent once Claude has written it? I was planning to remove its `cache_control` after the first call.**

It isn't permanent, so leave the marker on. With the default lifetime in Claude prompt caching, a system message can be evicted from the cache after more than 5 minutes without use. If the system message still carries `cache_control`, the next Messages API request writes it back. In Python:

```python
system=[
    {
        "type": "text",
        "text": "...long system prompt",
        "cache_control": {"type": "ephemeral"},
    }
]
```

A multi-turn conversation with explicit breakpoints therefore uses two markers. One stays on the system message in every request. The other moves each turn to the final block of the final message, which caches the growing history incrementally.